**Sumsub in the Claude marketplace**

Sumsub has a listing in the Claude marketplace on claude.com, where its tagline reads "Verify identities, businesses, and prevent fraud." The integration works by connecting Claude to the user's own Sumsub account. The listing opens its description with the line "Bring your compliance operations into Claude," and it offers an "Add to Claude" link that opens in a new tab.